# Recipe: live agent text with the Python SDK's accumulator helper

**Goal.** Print a Claude Managed Agents reply as it forms, then replace it with the final message. This uses event deltas, the beta preview events `event_start` and `event_delta` (`managed-agents-2026-04-01` header).

**Approach.** Each SDK that supports event deltas includes a helper that does the content block `index` bookkeeping (`Index` in C# and Go). The Python helper leaves the map from event `id` to preview in your hands. The code assumes an existing `client` and `session`, with `accumulate_managed_agents_event` imported from the SDK.

```python
previews = {}

with client.beta.sessions.events.stream(
    session.id, event_deltas=["agent.message"]
) as stream:
    for event in stream:
        match event.type:
            case "event_start":
                snapshot = accumulate_managed_agents_event(None, event)
                if snapshot is not None:
                    previews[event.event.id] = snapshot
            case "event_delta":
                preview = accumulate_managed_agents_event(
                    previews.get(event.event_id), event
                )
                if preview is not None:
                    previews[event.event_id] = preview
                    print("".join(block.text for block in preview.content))
            case "agent.message":
                previews.pop(event.id, None)
                print(event.content)
            case "span.model_request_end":
                previews.clear()
```

**Why the `pop` is safe.** The buffered `agent.message` is the final delivery for its `id` on this connection, and an `event_id` gets at most one `event_start`, so the entry will not be needed again.

**Changing the list.** `event_deltas` may hold `agent.message` and `agent.thinking`. Another value, or a list of more than 100 values, gets a 400 error.

**When to skip the helper.** If you need custom bookkeeping, keep your own temporary map keyed by `(event_id, index)` over the generated event types. That manual pattern is available in every language.